**Q: Where do the OAuth resource indicator and scope go for token refresh on a vault credential, and do I need them?**

Both are optional arguments in the `auth.mcp_oauth.refresh` block of the `anthropic_beta_vault_credential` resource in the Anthropic Terraform provider. The argument `resource` is a string holding the OAuth resource indicator. It cannot be updated in place, so changing it destroys and re-creates the credential. The argument `scope` is a string holding the OAuth scope for the refresh request. The `refresh` block's required arguments are different ones: `client_id`, `refresh_token_wo`, `token_endpoint` and `token_endpoint_auth`.